**Hi, GCP newbie here. I opened the archive's `iam` folder and found a YAML role file. What am I supposed to do with it?**

Read its comments. For a self-hosted Claude Managed Agents server that stores vault credential secrets in Google Cloud Secret Manager, the commands that grant access are written in the comments of `iam/gcp-secret-manager-role.yaml`, and you run them. The server authenticates to Google Cloud just as it does for inference.

The matching section of the server's settings file uses `type: gcp_secret_manager`:

```yaml
secret_store:
  type: gcp_secret_manager
  project: my-project        # the project ID, not its number
  prefix: cma-server-prod--
```

After granting access, test it with `cma-server validate-store`, run where the server runs and with the server's environment, before the first start.